**One run of an action handler in the Email Agent Demo, in sequence**

Actions in Anthropic's Email Agent Demo are email operations that a user clicks in chat. Each runs a function declared as `export async function handler(params: Record<string, any>, context: ActionContext): Promise<ActionResult>`, where `context` supplies the capabilities. A run that uses several of them could go in this order.

**First, a log line.** `context.log(message, level)` records the start in the server logs at level "info", "warn" or "error".

**Second, gathering.** Inside the try block, the handler reads mail through `context.emailAPI`, choosing among `getEmailById`, `getEmailsByIds`, `searchEmails`, `searchWithGmailQuery` (given a Gmail query string) and `getInbox` (with options like `limit` and `includeRead`). Outside data comes from `context.fetch(url)`.

**Third, analysis.** AI-powered processing goes through `callAgent`, where every field but `prompt` is optional:

```typescript
const analysis = await context.callAgent<ResultType>({
  prompt: "Analyze this email and extract key info...",
  systemPrompt: "You are an expert at...",
  tools: ["Read", "WebSearch"],
  maxTokens: 2000
});
```

**Fourth, reporting.** Messages can be injected into the chat session with `context.addUserMessage`, `context.addAssistantMessage` or `context.addSystemMessage`. A notification is shown by `context.notify`, whose `type` is info, success, warning or error and whose `priority` is high, normal or low.

**Last, the result.** In the pattern given by the demo's action-creator skill, a successful run calls `context.notify` and then returns `success: true` and a `message`, optionally adding `data` and `refreshInbox: true`. If something throws, the catch block logs the error and returns `success: false` with a failure message.